**Q: I've seen plenty of generated docs that only say things like "check your joins." What does Anthropic's data-context-extractor ask for to avoid that vagueness?**

Two of the template's Customization Notes address it. The data-context-extractor skill, part of the data plugin in the anthropics/knowledge-work-plugins repository, uses the template to generate a company's data analysis skill, and the notes instruct Claude on how to fill it in.

One note is "Add specificity," with the reason stated: "Generic advice is less useful than specific column names and values." The other is "Include real examples," which says sample queries should use actual table and column names. The template's Common Query Patterns section holds such samples, each marked `[SAMPLE_QUERY]` under a pattern name.